**I've inherited a Python project that still uses a 0.x release of the `anthropic` package. I'm fairly new to this. Does Claude Code have anything that helps move it to 1.x?**

It does. Claude Code 2.1.239 added a command for migrating Python projects from `anthropic` 0.x to 1.x:

```
/claude-api upgrade
```

The command belongs to `claude-api`, a skill bundled with Claude Code. In the same release, the skill's Python reference was updated for 1.x. One difference that the reference now reflects concerns timeouts: in 1.x they use `anthropic.Timeout`, not `httpx.Timeout`. If your project sets timeouts with `httpx.Timeout`, check those lines as part of the migration.